Suppose a company has created user profiles for all its customers, and one of those customers also serves Claude onward to its own clients. Neither fact widens who gets zero data retention. Profiles confer no eligibility, and for the customer that serves Claude onward, nothing beyond its internal use qualifies. On models covered by the company's terms, the offer is restricted to business customers that are eligible, which is not all of them. These are the eligibility rules for offering ZDR to end customers, meaning a company's own customers.